"The 1% problem: How domain expertise + Claude let a 2-person team hit #1 on a global classification benchmark" is the title of a session at Code w/ Claude 2026. Its presenter is the CEO and founder of Federation. The session's subject is trade compliance, and its description says the talk covers how a 2-person team, building on Claude, hit #1 on Alibaba's global HS classification benchmark.